**`headers` in a `websearch` entry**

The `headers` field of a `websearch` entry in `managedMcpServers`, the entry that enables web search in Claude Desktop on 3P, is an object that maps header names to values. It holds static routing and tenant headers, and they are sent only to the server's own origin. Credentials do not belong in it; those come from the headers helper script set in `headersHelper`. The header name below is only an example.

```json
"headers": { "X-Tenant": "example-tenant" }
```